# Specifying a verification job for MCP tunnel releases in a GitOps pipeline

A team that deploys its Claude Enterprise MCP tunnel with Argo CD wants release verification scripted. The job is needed because Argo CD, like Helm and Docker, ignores the signatures that Anthropic's release workflow puts on a release. The check has to run before each install or upgrade.

**Scope.** The job covers three artifacts in `us-docker.pkg.dev/anthropic-public-registry`:

- `charts/tunnel`, the Helm chart
- `images/tunnel-gateway`, the proxy
- `images/tunnel-client`, the client

**Inputs.** The chart version and three `sha256:` digests come from the MCP tunnel releases page. The job must not look digests up in the registry, because an older signed release would pass too. Keep the identity pattern easy to edit: if the signing identity changes, the releases page gives a new `--certificate-identity-regexp` value.

**Checks.** With cosign 3 or later, each `REF`, written as `<name>@<digest>` with the full registry path, gets a signature check and a provenance check:

```bash
set -- \
  --certificate-identity-regexp '^https://github\.com/anthropics/(mcp-gateway|tunnel)/\.github/workflows/publish\.yml@refs/heads/main$' \
  --certificate-oidc-issuer https://token.actions.githubusercontent.com

cosign verify "$@" "$REF" > /dev/null &&
  cosign verify-attestation --type slsaprovenance1 "$@" "$REF" > /dev/null &&
  echo "Verified $REF" || exit 1
```

**Pass rule.** All three artifacts print `Verified`. With fewer, the release isn't deployed.

**Later stages.** Argo CD installs, and those managed with `kubectl apply` or Kustomize, follow the Helm upgrade instructions wherever the tool has none of its own. Unless a step says otherwise, those commands assume `values.yaml` and the name `mcp-tunnel`. If the install has another name, the pipeline uses it in place of `mcp-tunnel` in every step and command. A Docker Compose install differs in that its commands run in the install's deployment directory.